The npm package `@zoom/meetingsdk` is what the Zoom plugin's SDK Upgrade Guide upgrades for the Zoom Meeting Web SDK. The guide, from the partner-built Zoom plugin in Anthropic's knowledge-work-plugins repository, gives three commands: one shows the installed version, one updates to the latest, and one installs a chosen version, with 2.18.0 as the example.

```bash
# Check current version
npm list @zoom/meetingsdk

# Update to latest
npm update @zoom/meetingsdk

# Or specific version
npm install @zoom/meetingsdk@2.18.0
```